`api_key_id` in the Claude API's legacy Messages usage report (`GET /v1/organizations/usage_report/messages`) holds the ID of the API key used. It is `null` when the report is not grouped by API key, and also, even with that grouping, for requests that used no API key, as with usage in the Claude Console or from most Claude Managed Agents sessions. Two related fields behave similarly when grouped: `workspace_id` is `null` for the default workspace, and `account_id` is `null` if no user account made the request.